**What does `"drop_block"` actually repair?**

Nothing in your history. On the Claude API, `prefix_mismatch_behavior: "drop_block"` (under `thinking.block_binding`, beta `thinking-binding-controls-2026-08-01`) discards thinking blocks whose preceding conversation was edited, so requests keep succeeding while the edit stays.

The costs are concrete. The prompt cache is invalidated from the first dropped block onward. Claude can spend more output tokens working out reasoning it can no longer read, and that repeats every turn if something changes every turn. Output quality and latency can be affected too.

Use it to measure, as a recorded stopgap while you fix the change, or for a planned drop such as after your own summary. Run evals on your own workload before relying on it, and don't leave it on to hide an edit your code keeps making.